Automatic caching on the Claude API spreads the cost of a cache write across the turns of a single conversation and no further. Two situations therefore call for explicit `cache_control` breakpoints, the markers a developer places in the request: many independent conversations sharing a static prefix, and prefix layers that change at different rates. In the worked example of Anthropic's cookbook, a single explicit breakpoint on the static system prefix roughly halved cost per task over a queue of independent tasks.